**When does a model switch begin to apply?**

The next session you create is the first to use a newly chosen Claude model on Claude Managed Agents (beta). That rule has exceptions, since certain cases keep the old model even after the change. The switch is made on the agent definition, which the server persists and versions: when a new model is released, you send an update to the definition's `model` field, spelled `Model` in C# and Go.